Some requests to a school timetable builder are trivial room swaps, while others rearrange a whole term. The C# developer has been adding "keep it quick" or "think very carefully" to the prompt text to steer how much each job costs and how good the result is.

The Claude C# SDK offers request settings for that trade-off. Adaptive thinking, set with `Thinking = new ThinkingConfigAdaptive()`, is combined with an effort level placed inside `OutputConfig`, and together they provide cost-quality control:

```csharp
var response = await client.Messages.Create(new MessageCreateParams {
    Model = "claude-opus-5-6",
    MaxTokens = 16000,
    Thinking = new ThinkingConfigAdaptive(),
    OutputConfig = new OutputConfig { Effort = Effort.Max },
    Messages = [new UserMessageParam { Content = termRequest }],
});
```

For a room swap, the app keeps the thinking line and picks another of the four levels: `Effort.Low`, `Effort.Medium`, `Effort.High` or `Effort.Max`.